An admin tool with a "show more" action needs to decide for itself when another page of Claude API results is fetched. A plain `for` loop over a `list()` result in the Anthropic Python SDK would not suit, since it runs through every page. For manual control, the program keeps the returned page object and uses `first_page.has_next_page()`, `first_page.get_next_page()` and `first_page.next_page_info()`.

```python
first_page = client.messages.batches.list(limit=20)
print(first_page.has_next_page())
print(first_page.next_page_info())
```

In this snippet `client` is an `anthropic.Anthropic()` instance listing Message Batches.